Priya, a postdoc in immunology, has picked up AI tips from hallway chats and scattered videos, and none of it adds up to a way of working. She has a free afternoon and wants something organized that fits into it.

AI Fluency for Scientists (beta), a course on Claude Academy, is a structured program that teaches scientists how to approach their work in an AI-fluent way. It has 40 lessons and takes about 3 hours, so one afternoon is roughly enough. Each lesson takes 2 to 7 minutes, and most are hands-on exercises in Claude.

Priya should know two things before she starts. The course is in beta, and it offers no completion badge, so finishing it gives her no badge to add to a training record or profile.